`RTMS_ZCC_VOICE_EVENT_TYPE`, the Zoom RTMS enum for Zoom Contact Center voice events, assigns its highest values to transfers and conferences. The transfer events are 18 `TRANSFER_INITIATED`, 19 `TRANSFER_CANCELED`, 20 `TRANSFER_ACCEPTED`, 21 `TRANSFER_COMPLETED`, 22 `TRANSFER_REJECTED` and 23 `TRANSFER_TIMEOUT`. The conference events are 24 `CONFERENCE_CANCELED`, 25 `CONFERENCE_PARTICIPANT_CANCELED`, 26 `CONFERENCE_PARTICIPANT_INVITED`, 27 `CONFERENCE_PARTICIPANT_REJECTED` and 28 `CONFERENCE_PARTICIPANT_TIMEOUT`. These values are listed in the RTMS data-types reference of the partner-built Zoom plugin for Claude.